The insurance support ticket classifier in the Claude Cookbook guide "Classification with Claude" (May 19, 2024) sorts tickets into 10 categories. In the guide's order, they are Billing Inquiries, Policy Administration, Claims Assistance, Coverage Explanations, Quotes and Proposals, Account Management, Billing Disputes, Claims Disputes, Policy Comparisons, and General Inquiries. The categories belong to a synthetic problem definition, generated by Claude 3 Opus along with the data and labels.